Some system instructions are needed only briefly in a Claude conversation, up to the moment the user sends the next message. Claude Platform supports adding such an instruction mid-conversation. Once the next user message arrives, the instruction remains in the history while rendering nothing and adding no input token cost. This is called a turn-scoped system message.